Lack of dedicated engineering bandwidth is the delay Anthropic flags for one component of an enterprise agent project. The matching week-one request is a named engineer who has time to build the runner and the first graders, and it usually belongs to the team building the agent. The component is the evaluation harness, which runs and scores test cases, as described in "Don't let infrastructure slow down your agent build."